`/v1/messages` with `context_management` is the endpoint to which threshold compaction's data handling terms apply. Those terms are two: the feature is eligible for zero data retention, with restrictions on Covered Models, and it is not HIPAA eligible. Threshold compaction is the Claude Messages API beta that summarizes older context at a token trigger, enabled through a `compact_20260112` edit in `context_management.edits`.